**Q: I don't know the mnemonic for the economic indicator I need. I assume LSEG's `qa_macroeconomic` can also search on a description?**

It can. The `qa_macroeconomic` tool on LSEG's LFA MCP Server is a database of macroeconomic indicators that you search by mnemonic or by description. From there you can retrieve either the latest values or a time series. It is part of the Quantitative Analytics category (`~~qa`) in the LSEG Financial Analytics Plugin. The same category holds `qa_historical_equity_price`, the tool for stock history, which returns historical equity prices with OHLCV data, total returns and beta.